**Q: Zoom Meeting SDK on Windows: what's the call order to start raw recording?**

The Windows reference in the partner-built Zoom plugin (Anthropic's knowledge-work-plugins repository) checks permission before starting. Get the recording controller from the meeting service and check it for null. Call `CanStartRecording(false, 0)`, and call `StartRawRecording()` only when the result is `SDKERR_SUCCESS`. Any other result means that host, co-host or recording permission is needed, so the example calls `RequestLocalRecordingPrivilege()` and returns false. Here is the pattern with its log messages removed:

```cpp
bool CheckAndStartRawRecording() {
    IMeetingRecordingController* recordCtrl =
        meetingService->GetMeetingRecordingController();

    if (!recordCtrl) {
        return false;
    }

    SDKError canStart = recordCtrl->CanStartRecording(false, 0);

    if (canStart == SDKERR_SUCCESS) {
        SDKError err = recordCtrl->StartRawRecording();
        if (err == SDKERR_SUCCESS) {
            return true;
        } else {
            return false;
        }
    } else {
        recordCtrl->RequestLocalRecordingPrivilege();
        return false;
    }
}
```